Over a weekend, Oksana is adding reusable task instructions to a small terminal agent. The model can already open files through a tool, and she doesn't want to write new tooling only to tell it what is on offer.

For her Agent Skills support, the system prompt is the natural home for the skill catalog, the list of each skill's name, description and `SKILL.md` path. She adds the catalog as a labeled section of the system prompt and puts brief instructions on how to use skills just before it. This is the simplest approach, and it works with any model that has access to a file-reading tool. The other common placement, inside the description of a dedicated activation tool, also works, but system prompt placement is simpler and more broadly compatible.